`AUTH`, `CLIENT_ID` and `REDIRECT_URI` open the Python examples for Sign in with Claude (Claude Platform, beta), followed by a function that returns the client assertion JWT. The code relies on `httpx` and `authlib` and makes its own HTTP calls, as `auth.claude.com` has no SDK coverage. Copy your client ID from platform.claude.com once your OAuth app is registered.

```python
import os
from pathlib import Path

AUTH = "https://auth.claude.com"
CLIENT_ID = "clid_01ABcDeFgHiJkLmNoPqRsTuV"
REDIRECT_URI = "https://app.example.com/claude/callback"


def client_assertion() -> str:
    return Path(os.environ["CLIENT_ASSERTION_FILE"]).read_text().strip()
```